While debugging a translation-management tool, a Java developer has been adding print statements to follow a Claude Managed Agents session, and wants a link that teammates can open instead. Each session has a trace on Claude Platform. Its address is `https://platform.claude.com/workspaces/default/agents/sessions/` followed by the session ID. With the Java SDK, print it right after `client.beta().sessions().create` returns the `session` object:

```java
System.out.println("Trace: https://platform.claude.com/workspaces/default/agents/sessions/" + session.id());
```

The `default` segment refers to the Default workspace, so the URL applies as written only when the API key is in that workspace. This team's key belongs to a different one, so they replace `default` with their workspace ID and leave the rest of the path unchanged.